`ENABLE_TOOL_SEARCH` became the way to opt in to tool search for Claude Code on Vertex AI as of version 2.1.119 (April 23, 2026). That release disabled tool search by default on Vertex AI in order to avoid an unsupported beta header error. The change in default was reported for Vertex AI specifically, and users there who wanted the feature had to opt in.